"Building Agents with Claude Opus 4.8: Live Demos with Letta and Browserbase," an on-demand Anthropic webinar, contains two live product demos. Letta and Browserbase each demonstrate how they have integrated Claude Opus 4.8 into their products. According to Anthropic's description of the session, the demos feature real workflows and results.